Every time Rafael tests his tool server in Claude for Desktop, he reopens the log files in a text editor, scrolls to the bottom, asks a question, and reloads to see what changed. He would like to watch new lines arrive as he types questions.

A single `tail` command handles this for Claude for Desktop's Model Context Protocol (MCP) logs. It lists the recent entries and then follows along as new ones are written.

On macOS:

```bash
tail -n 20 -f ~/Library/Logs/Claude/mcp*.log
```

On Linux:

```bash
tail -n 20 -f ~/.config/Claude/logs/mcp*.log
```

The pattern `mcp*.log` matches both kinds of file in the directory: `mcp.log`, with general logging on connections and connection failures, and the `mcp-server-SERVERNAME.log` files, with each named server's stderr output.